A note expressing excitement about the future came from an unexpected sender at Syracuse University: someone who had been among the biggest critics of bringing in AI and had feared it would ruin education. Why did she change her mind? "I think it's because she was heard," said Jeff Rubin, the Chief Digital Officer who led the university's Claude rollout. In his reading, given in Anthropic's customer Q&A, she came to see that her own education mattered to the effort as much as the students' did.